A paid lever is a Claude API latency change that costs extra money; fast mode, pre-warming, a longer cache duration and keep-alives are examples. When one fits the workload, it remains among the options and is marked as costing more. Wherever prices are being stated, its price appears too, taken from current pricing information. Hiding such a lever and pushing it are treated as equally wrong.